The top-level request field `server_timeout_minutes` lowers the Claude API's server timeout, which is the longest the API works on one request. Without the field the timeout is 60 minutes. The field accepts an integer from 15 to 60, so it can shorten the timeout and cannot extend it. The request must also send `resumption-2026-10-08`, the beta header of Resumable Messages.

```json
"server_timeout_minutes": 40
```

On Claude Models on Google Cloud (Anthropic managed), a request can end after 30 minutes, so a value from 15 to 29 lets the turn pause first.